A security lead at a logistics company has more application code than her small team can review by hand, and she wants a tool that both finds flaws and suggests how to fix them. Her company is a Claude Enterprise customer, so Anthropic's Claude Security is open to her. Anthropic announced Claude Security as a public beta for Claude Enterprise customers: it scans code for vulnerabilities and generates proposed fixes using the model Claude Opus 4.7. A friend of hers at a smaller firm on a Claude Team plan could not start at the same moment. At the public beta launch, Anthropic said that access for Claude Team and Max customers was coming soon.